A security lead at a home-cleaning booking app has listed who could alter Claude's private route into the company's internal tools. Three admins can, and they sign in without going through the company's identity provider, so its session rules never apply to them.

The recommended fix for organizations running MCP tunnels on Claude Platform (research preview) is to enable SSO, single sign-on, for the organization. The reason lies in where control sits. Tunnels, federation rules and service accounts are all managed in the Claude Console, so the admins who can change them matter to the tunnel's security. With SSO enabled, the identity provider's session controls are enforced on those admins.

SSO addresses administrators in the Console. Authorization at the tool servers is handled by another practice, requiring OAuth on every upstream MCP server behind the tunnel.